**A browser driver that supports only some actions**

Your browser backend doesn't have to support every action in Claude's browser use tool. With the beta browser toolset in the Anthropic Python or TypeScript SDK, you implement only the actions, called members, that the browser can perform, and the rest are declared to the API as disabled. A stray call from Claude to a missing member produces an error from the SDK without ending the run. One exception applies: an `execute` override alters which members go out as disabled. The driver that holds these overrides is your subclass of `BetaAbstractBrowserToolset20260801`.